**Q: Will `desktop_local_policy_check_failed` fire for every session a user opens in Claude Desktop? I'm expecting a flood.**

It isn't sent per session. Claude Desktop sends the event to your collector when it first finds that a limit from your policy is missing from the device's Claude Code managed settings: once for Code sessions and once for sessions in the Claude tab. It sends the event again in three cases: other limits are missing later, a limit is missing after a restart of Claude Desktop, or a limit is missing after the check had passed. The check requires Claude Desktop 5.1231.0 or later, and delivery requires `otlpEndpoint` to be set with `otlpDesktopLogLevel` not `off`.